A finance analyst preparing a budget spots per-minute rates in a colleague's cost script and asks whether they can go straight into the forecast. The colleague copied them from the Video SDK cost calculator in the partner-built Zoom plugin's "Minutes Calculation for Billing" guide (anthropics/knowledge-work-plugins). They cannot be treated as real prices: the guide labels them as example values and says to check current Zoom pricing.

```javascript
// Pricing tiers (example - check current Zoom pricing)
const PRICING_TIERS = [
  { upTo: 10000, pricePerMinute: 0.0050 },
  { upTo: 50000, pricePerMinute: 0.0040 },
  { upTo: 100000, pricePerMinute: 0.0030 },
  { upTo: Infinity, pricePerMinute: 0.0025 }
];
```

Each entry pairs a cumulative upper limit, `upTo`, with a rate for the participant-minutes in that band. The last tier sets `upTo: Infinity`, so every minute beyond 100000 is covered. The analyst should compare the limits and rates with Zoom's current pricing before relying on any total.